**Q: I opened the Claude Cookbook "JSON mode" notebook and noticed it sets an older model. Can I just bump it to Claude Haiku 5.5?**

Not for the cells that use prefill. The notebook, published March 3, 2024, deliberately pins a legacy model:

```python
MODEL_NAME = "claude-haiku-4-5"
```

The reason is that it demonstrates assistant-message prefill, meaning the request's last message has the assistant role, and Claude Haiku 4.5 is the only model that accepts this. Claude Haiku 5.5 returns a 400 for such requests, as do Claude Opus 5.5, Claude Sonnet 5.5 and Claude Fable 5.1. To adapt the notebook to a current model, remove the trailing assistant messages and rely on the tag-and-stop-sequence techniques, or use structured outputs (`output_config.format` with a JSON schema) for guaranteed JSON.